**Is there a quick way to find which parts of my repo might be rewriting conversation history and breaking preserved thinking on the Claude API?**

Yes. The `prefix_diff.py` helper from Anthropic's preserved thinking migration workflow has a scan mode:

```text
python3 shared/preserved-thinking-migration/prefix_diff.py --scan path/to/repo
```

It goes through your application's code and prints leads as `file:line`, grouped by cause, so you get a reading list organized by kind of edit. The background: on models with preserved thinking, such as Claude Fable 5.2 and Claude Haiku 5.5, each `thinking` block's `signature` records the `system` prompt, the `tools` set and every earlier message. Code that changes any of those between requests loses the later reasoning or fails the request, and the scan points at likely places.